Changing one model name in a config file looks harmless to the developer of a screenplay-feedback tool. The studio behind it has an agreement that Anthropic does not keep prompts or replies, and he expects every model on the Claude API to behave identically under it.

Retention can depend on the model. The agreement is legacy zero data retention (Legacy ZDR), under which prompts and responses are not stored at rest after the response returns, except where needed to comply with law or combat misuse. A group that Anthropic calls Covered Models is listed outside its coverage. These models require 30-day data retention unless the organization qualifies to use them with zero data retention, and each has its own Legacy ZDR rule. Before editing the config, he should check Anthropic's model-specific data retention requirements to see whether the new model is a Covered Model and which rule applies.